**Worked Example: A Service Contract with the Jotform Sign Plugin for Claude**

A freelance designer needs a service contract signed by a client and then by herself. She has added Jotform Sign, the e-signature plugin from the Claude marketplace, and she does the whole job by conversation.

**Generating the draft.** She begins with a plain request: "Create a service contract for a logo design project." Jotform Sign generates signable documents from natural language prompts like this one.

**Adding fields.** Her next message asks for a signature field and a date for each party, plus initials beside the payment terms. Signature fields, dates, initials, and other fillable fields are all things the plugin can add.

**Setting who signs and when.** She names the client and herself as recipients and asks that the client sign first. Recipients and signing order are configurable, as are approval workflows, which this contract does not need.

**Sending and following up.** After the contract goes out, she asks Claude where it stands. The plugin lets users track document status and manage signed documents in one place.

Jotform Sign lists eleven tools, shown here with a loose grouping by name:

- Documents: `create_sign_document`, `display_sign_document`, `edit_sign_document`, `update_sign_document_content`
- Signers and signing: `get_signers`, `update_signer`, `send_for_signature`, `get_signing_status`
- Others: `list_submissions`, `mcp_app_request`, `search`